Up to 20 PDFs and 100 answers at once is the review capacity stated for CiteLLM, a PDF verification connector in the Claude marketplace. Within a review, each answer can be approved or flagged by the user. Two exports are offered for an audit trail, according to CiteLLM: one is a highlighted PDF and the other is an evidence report.